A team lead is writing her first rules file for confining an agent's commands and wants to see how the whole thing is laid out.

The README of Anthropic Sandbox Runtime (srt) gives a complete example settings file. It has a `network` object, a `filesystem` object, and an `ignoreViolations` map from command patterns such as `*` or `git push` to lists of paths. Four top-level booleans follow, all false in the example. Here it is with the domain list shortened:

```json
{
  "network": {
    "allowedDomains": ["github.com", "*.github.com"],
    "deniedDomains": ["malicious.com"],
    "allowUnixSockets": ["/var/run/docker.sock"],
    "allowLocalBinding": false
  },
  "filesystem": {
    "denyRead": ["~/.ssh"],
    "allowRead": [],
    "allowWrite": [".", "src/", "test/", "/tmp"],
    "denyWrite": [".env", "config/production.json"]
  },
  "ignoreViolations": {
    "*": ["/usr/bin", "/System"],
    "git push": ["/usr/bin/nc"],
    "npm": ["/private/tmp"]
  },
  "enableWeakerNestedSandbox": false,
  "allowNestedUserNamespaces": false,
  "enableWeakerNetworkIsolation": false,
  "allowAppleEvents": false
}
```

By default srt looks for this file at `~/.srt-settings.json`.